**I run a sales team and I'm trying to picture this concretely. What might a Cowork plugin for sales actually contain?**

Anthropic uses sales as its own example. A sales plugin for Cowork could connect Claude to your CRM and your knowledge base, teach it the sales process your team follows, and supply commands that cover everything from prospect research to call follow-ups. You decide what goes into the plugin a single time. After that, Claude draws on that context whenever it is relevant. A Cowork plugin in general is a bundle of skills, connectors, slash commands, and sub-agents that makes Claude a specialist for a role, team, and company.